**Turning auto mode off on cloud platforms in Claude Code**

Someone running Claude Code through Bedrock, Vertex AI or Foundry who doesn't want auto mode available has to disable it explicitly as of version 2.1.207 (July 11, 2026). That release offered auto mode on these platforms without the earlier `CLAUDE_CODE_ENABLE_AUTO_MODE` opt-in, so skipping the opt-in no longer kept the mode unavailable. The setting that turns it off is `disableAutoMode`.